A developer who wants to pair a Model Context Protocol (MCP) tool with an interactive user interface is working with an extension that is still being actively developed. That extension is called MCP Apps. Feedback on it is collected in the `modelcontextprotocol/ext-apps` repository on GitHub: bug reports and improvement ideas go in as issues, and talk about the extension's direction goes to GitHub Discussions.